# Voice and Audience in SKILL.md

A skill for a Claude Code plugin has an unusual reader. The skill-development skill in the plugin-dev plugin (anthropics/claude-plugins-official) points out, in Step 4 of its Skill Creation Process, that a skill is created for another instance of Claude to use. The content should be beneficial and non-obvious to Claude, which means procedural knowledge, domain-specific details and reusable assets that help the other instance execute its tasks more effectively.

Two conventions govern the wording of SKILL.md, the file that holds a skill's metadata and instructions.

The first concerns instructions. They are written in imperative/infinitive form, meaning verb-first, and never in the second person. "To accomplish X, do Y" is the objective, instructional model, in place of "You should do X" or "If you need to do X". The stated reason is consistency and clarity for AI consumption.

The second concerns the `description` field in the YAML frontmatter, whose template also contains `name` and `version: 0.1.0`. The description is written in the third person and lists concrete, specific trigger phrases, the words users would actually say. The pattern is `This skill should be used when the user asks to "specific phrase 1", "specific phrase 2", "specific phrase 3".`

A good description, according to the skill-development skill:

```yaml
description: This skill should be used when the user asks to "create a hook", "add a PreToolUse hook", "validate tool use", "implement prompt-based hooks", or mentions hook events (PreToolUse, PostToolUse, Stop).
```

Its three bad examples carry comments naming each fault:

```yaml
description: Use this skill when working with hooks.  # Wrong person, vague
description: Load when user needs hook help.  # Not third person
description: Provides hook guidance.  # No trigger phrases
```